While sketching an architecture diagram for a board-game rules assistant, a developer draws one big box labeled "Google Cloud" and puts every Claude call inside it, with Google named as the company handling the data. The assistant uses Claude Models on Google Cloud (Anthropic managed), the Claude API run by Anthropic and reached through a Google Cloud project.

The diagram needs two corrections. First, the data processor for this offering is Anthropic. Google Cloud handles access and billing. Second, the box doesn't hold everything: some supporting services, Anthropic's trust and safety systems among them, process data outside Google Cloud.

For the note on how long data is kept, the developer can point to the Claude API's data retention policy. The Anthropic managed offering follows that same policy, with its model-specific requirements included, so the note should be checked against each model that the assistant calls.